A wedding planner keeps reloading a venue's rates page to see whether the prices have moved. She also repeats the same search each week for newly opened venues in her region. Both habits cost time, and most checks turn up nothing.

TinyFish, a plugin for Claude, monitors websites for changes. A user sets up a recurring monitor, a check that repeats, on either a web page or a search topic. Monitors serve price tracking, change detection, content updates, and alerts when something new appears. The planner's two habits match the two kinds of target: the rates page is a web page to monitor for price tracking, and new venues are a search topic to monitor for alerts when something new appears.